A second trip through the approval screen turns a tokenless customer into one with their own OAuth tokens. In the Claude Platform Linked billing beta, tokenless describes a customer who approved the deprecated `org:billing_attribution` scope and nothing more. Prepare the app first by confirming that it has a default workspace and that both `billing:attribution` and **Offline access** are on in its permissions. Then send the customer to approve again, asking for exactly these scopes:

```
billing:attribution offline_access
```